**Q: My request builder for Claude Sonnet 4.5 sets `top_p`, gives thinking a budget, and ends `messages` with a half-written assistant turn. Which of those can I keep for Claude Sonnet 5.6?**

None of the three. Each returns errors on Claude Sonnet 5.6:

- **Sampling parameters:** omit `temperature`, `top_p` and `top_k`.
- **Thinking budget:** you can't set one. Leave out `thinking` or set its type to `"adaptive"`, and use effort to control how much the model thinks.
- **Prefill:** that half-written assistant turn is a prefill, and `messages` must not end with one.

Budgets and sampling parameters are changes for code written for Claude Sonnet 4.6, Claude Sonnet 4.5, Claude Sonnet 4 or Claude Haiku 4.5. Prefill is a change for code coming from Claude Sonnet 4.5, Claude Sonnet 4 or Claude Haiku 4.5.